**Letting an admin scope satisfy its base scope**

A role that holds `meeting:read:admin` can be treated as also covering `meeting:read`. An application's check does this by stripping `:admin` from the role's scope and comparing the base form with the scope being required:

```javascript
    if (scope.endsWith(':admin')) {
      const baseScope = scope.replace(':admin', '');
      if (baseScope === requiredScope) return true;
    }
```

An exact match passes as well, and a role name missing from the `ROLES` definitions produces false. This logic is the `roleHasScope(role, requiredScope)` function, an example for a developer's backend in the Zoom plugin's authorization-patterns reference.